**Showing readers where an answer came from**

A museum runs a question-and-answer kiosk over its exhibition catalogues. Visitors keep asking where a statement comes from, so Marek, the volunteer who wrote the Python backend, told Claude in the prompt to add page references in brackets. He parses them with a regular expression that often breaks.

Before patching the expression again, Marek should look at citations, an API feature that the Anthropic Python SDK supports. The SDK added citations in version 0.45.0, released on 2025-01-23.

The kiosk server was set up in December 2024 and still has version 0.42.0 (2024-12-17), which came out before citations were added. His first step is therefore to raise the SDK version to at least 0.45.0, and then to try citations in place of his bracket convention.